Picture a pipeline whose Workload Identity Federation rule covers both a staging workspace and a production workspace on the Claude API. The rule alone doesn't say which of the two a given run of the Anthropic Terraform provider should work in. That choice is written in the job's federation profile, the JSON file selected by `ANTHROPIC_PROFILE`, through its `workspace_id` setting. The same setting names the workspace when a rule covers every workspace.